Suppose a PHP backend has started a Claude Managed Agents session (beta SDK namespace) and now needs to hand the agent its task. Two things are required: the session's ID and a list of events describing the input. The input is an event of type `user.message` containing text blocks. Even a single message sits inside an array, because `events` takes a list. The call that delivers it is `$client->beta->sessions->events->send()`:

```php
$message = [
    'type' => 'user.message',
    'content' => [['type' => 'text', 'text' => 'Summarize the repo README']],
];
$client->beta->sessions->events->send($session->id, events: [$message]);
```

If the replies are to be read live, open the event stream before making this call.